An e-book indexing tool cuts each manuscript into chunks whose sizes were tuned on Claude Opus 4.5. On Claude Fable 5 the same chunks register as noticeably bigger, although not a word of them has changed.

The tokenizer, which splits text into the tokens that a model counts, explains it. Claude Fable 5 and Claude Mythos 5 launched on June 9, 2026 with the tokenizer introduced in Claude Opus 4.7. Against models older than Opus 4.7, identical text produced roughly 30% more tokens.

That figure was approximate, because the exact increase depended on content and workload shape. A cookbook and a novel need not grow by the same share. To retune, the developer sends real chunks from several books to the token counting API with `model: "claude-fable-5"` and sets the chunk sizes from the counts that come back.